**Q: How do I get Claude Code to check our repo's pull requests for security holes automatically?**

Install the Claude Code security review GitHub action in the repository. Setup has three steps:

1. Open your repository's GitHub Actions settings.
2. Work through the step-by-step installation guide at https://github.com/anthropics/claude-code-security-review.
3. Configure the action to fit your team's security requirements.

With the action installed and configured, every pull request is reviewed for security vulnerabilities when it is opened. These automated reviews should run alongside your manual code reviews and existing security practices, which they are not meant to replace.